Handing a model a tool does not always lead to as many calls as the developer hoped for. With Claude Sonnet 5 on the Claude API, the prompt can close that gap by stating the occasions for using each tool and the right way to use it. For unused web search tools, that means a clear description of the reasons to search and the method to follow. This technique is explicit tool-use instruction, and it works through prompt wording alone.